**Zoho Sprints MCP connector: actions and permissions**

The Zoho Sprints MCP connector is a Claude marketplace connector through which AI assistants manage agile projects in natural language. According to its listing on claude.com, it can create, update and manage three things: sprints, work items and project activities. The listing attaches a condition to these actions, opening the statement with the words "With the required permissions". It does not spell out which permissions those are.